The system prompt is where the metadata of each loaded Agent Skill, meaning its name and description, competes for Claude's attention. With too many Skills active at once, Claude might fail to select the right one or miss relevant ones entirely. The general guideline is to limit how many Skills load simultaneously. An organization measures recall accuracy with its evaluation suite as Skills are added and stops adding when performance degrades.